**Unassigned** is the status that Claude for Government gives to a user who holds no seat on any of the organization's seat tiers. An **Unassigned** user has no model access. The status has one exception: a new person from the organization's directory who got no seat because a tier was full is not **Unassigned**, since that person isn't added to the organization yet.